For a weekly reliability chart, the team behind a Go crossword-clue generator wants failed Claude API calls counted by HTTP status. Their first idea is a custom HTTP wrapper that records each exchange.

The Anthropic Go SDK already hands over those details. Whenever the API answers with a non-success status, the returned error has type `*anthropic.Error`. It holds the `StatusCode`, the `*http.Request` and `*http.Response` values for that call, and the JSON of the error body, which is exposed much like the SDK's other response objects. Extract it with `errors.As`:

```go
failures := map[string]int{}

var apierr *anthropic.Error
if errors.As(err, &apierr) {
	failures[fmt.Sprint(apierr.StatusCode)]++
}
```

Failures that do not come from the API, such as being unable to connect, have other types and need their own tally.